Mythos support for on-demand compaction, the Messages API beta that summarizes a conversation when the application sends the `compaction` parameter, is the same on three offerings. Claude Models on Google Cloud (Anthropic managed), Claude Models on Google Cloud (Google managed) and Microsoft Foundry (hosted on Anthropic) each list Claude Mythos 5.2, Claude Mythos 5.1 and Claude Mythos 5. Claude Mythos Preview is not on that shared list. Microsoft Foundry (hosted on Azure) has no Mythos model listed at all.